`z.object()` in TypeScript and a nested Pydantic model in Python replace a map-like field in Claude structured outputs when the keys are known, because they list those keys. When the keys cannot be known in advance, the replacement is an array in which each item has a `key` and a `value`. Some rules differ on Claude 5.5 and earlier models. The array form is:

```json
{
  "type": "array",
  "items": {
    "type": "object",
    "properties": {
      "key": { "type": "string" },
      "value": { "type": "string" }
    },
    "required": ["key", "value"],
    "additionalProperties": false
  }
}
```